When one agent hands a link to another on Claude Managed Agents (beta), what matters is how the sending agent got it. The link must have come through a qualifying source, for instance a user message, a search result address, or the non-error result of a directly called custom tool. That last route holds even when the tool echoes its input, so text originally authored by Claude can qualify by passing through it. This is how the `web_fetch` rule about previously seen URLs works in multiagent sessions.